An `invalid_request_error` that appears after naming a tool in `tool_choice` on the Claude API can come from that tool's `allowed_callers` setting. If `"direct"` is missing there, the tool is not a valid target for `tool_choice`. A developer who wants to keep naming the tool should put `"direct"` in its `allowed_callers`. One who is content to have Claude reach the tool from its own code should take it out of `tool_choice`. The rule belongs to programmatic tool calling, in which Claude's code calls tools within a code execution container.